**Do I need one JSON structure for setting a spend limit on a new Claude Managed Agents session and a different one for editing it later?**

No, a single structure serves both. In the Claude Managed Agents beta (`managed-agents-2026-04-01`), a session budget is written this way:

```json
"budget": {
  "type": "limit",
  "max_list_cost": { "amount": "2500", "currency": "USD" }
}
```

Include it in the body of `POST /v1/sessions` to start a capped session, and send it again to `POST /v1/sessions/$SESSION_ID` with a different `amount` to move the cap. The `amount` is a count of cents written as an integer string, so "2500" means $25.00. The cap is a hard limit, measured at list prices, and USD is the only currency. Two rules differ by call: a budget can be added only at creation, and an updated cap must exceed the list cost consumed so far.